`audience` is a field in the `match` block of a Workload Identity Federation rule, and for Idira Secure Workload Access (SWA) workloads calling the Claude API it is set to `https://api.anthropic.com`. Leaving the field out doesn't turn the check off. A rule without `audience` still checks the JWT-SVID, the workload's short-lived identity token, for `https://api.anthropic.com`.